Teachers who use a classroom-newsletter service each pick a weekday for an agent to draft their letter. The backend creates one recurring job per teacher. There are 870 today, and a school district with 300 more teachers is about to sign.

Each of those jobs is a scheduled deployment in Claude Managed Agents, the beta feature that lets an agent start sessions on a cron schedule. A maximum of 1,000 scheduled deployments is supported for each organization. The count is organization-wide, so deployments created for the company's other products count toward the same 1,000.

Adding the district would bring the total to 1,170, which is over the cap. An organization that needs more than 1,000 should contact Anthropic support, and the developer can do so before onboarding starts.